A systems engineer at a manufacturing company wants uploads to Claude to pass through the company's own allow-or-deny service. She asks two things in the team channel: who has to switch this on, and where the switch is.

What she wants is file checks, a beta capability of Inference hooks on Claude Enterprise that Anthropic announced on December 4, 2026. It lets the organization's endpoint, that deciding service, deny files uploaded in chats and classic projects in claude.ai before Claude stores them. Because file checks are off by default, someone has to enable them, and the role that does so is an Owner. The Owner opens Organization settings, goes to Data and privacy, then to Inference hooks, and turns on Check files. The engineer forwards the path to her organization's Owner: Organization settings > Data and privacy > Inference hooks.